To rewrite the system prompt of a Claude Managed Agents (beta) agent from Python only if nobody has changed the agent since it was read, send along the version from that read. Here `agent` holds the agent object obtained earlier, and the result reports the new version. Without `version=`, the same `client.beta.agents.update` call would apply regardless of the current version.

```python
updated_agent = client.beta.agents.update(
    agent.id,
    version=agent.version,
    system="You are a helpful coding agent. Always write tests.",
)
print(updated_agent.version)
```